A summary that stops mid-thought, or never shows up, while the Claude Messages API reports success is a known symptom under threshold compaction, the beta that summarizes older context at a token threshold. One possible cause is the request's token limit, which caps the summary too. The setting to check is `max_tokens`, named `MaxTokens` in C# and Go and `maxTokens` in Java and PHP.